`messages.append({"role": "assistant", "content": response.content})` is the Python SDK line that returns Claude's thinking blocks to the Claude API intact during a tool loop. It adds the entire response as an assistant message, and it runs before the tool result is added:

```python
response = send()
messages.append({"role": "assistant", "content": response.content})
```

Here `send()` is a helper that calls `client.messages.create` with thinking and tools enabled. The thinking blocks, which hold the reasoning, must go back unchanged. A loop that edits or rebuilds them gets a 400 error from the API.